# Planning a rollback: what returning to Claude Fable 5 or Claude Mythos 5 involves

Suppose you upgraded to Claude Fable 5.2 or Claude Mythos 5.2 and want a path back to the earlier model. Two things change on that path: the reasoning that open conversations carry, and the price.

## Reasoning stays behind

`thinking` blocks hold a model's reasoning from earlier turns. Claude Mythos 5.2 reads the blocks that Claude Mythos 5 wrote, so the upgrade preserves them. The reverse fails quietly: Claude Mythos 5 can't read Claude Mythos 5.2's blocks, so the API drops them and the request still succeeds. A router or fallback that sends a Claude Fable 5.2 conversation to Claude Fable 5 has the same effect, and Claude Fable 5 continues without those blocks.

Keep passing all `thinking` blocks back unchanged on each Claude Fable 5.2 turn, empty ones included.

If your rollback drill replays stored conversations, mind the account. The API discards Claude Fable 5.2 thinking blocks that a different account produced. Replay through the originating account or one linked to it.

## The bill goes up

The Fable pair and the Mythos pair have the same three prices, in USD per million tokens:

| Token type | Claude Fable 5.2, Claude Mythos 5.2 | Claude Fable 5, Claude Mythos 5 |
|---|---|---|
| Input | $8 | $10 |
| Output | $40 | $50 |
| Prompt cache reads | $0.20 | $1 |

At equal token counts, 50 million input tokens, 5 million output tokens and 200 million cache-read tokens cost $640 on a 5.2 model ($400 + $200 + $40). The same volume costs $950 after a rollback ($500 + $250 + $200).